**Glossary: the moving parts of a Claude agent**

**Build path.** One of the three ways to build with Claude: the Messages API, the Claude Agent SDK, or Claude Managed Agents. Picking one settles two linked quantities, namely how much control the developer keeps and how much of the implementation passes to Anthropic. Keeping more of the first means offloading less of the second.

**Agent loop.** The repeating cycle that drives an agent through a task. Every path has one, but its author and its home change. On the Messages API, the developer writes the loop. The Claude Agent SDK supplies it ready-made, inside a process that the developer runs. On Claude Managed Agents, Anthropic hosts it.

**Tool execution.** The work of actually running the tools that an agent uses. Both the Claude Agent SDK and Claude Managed Agents provide it, so a developer on either path does not have to write it.

**Developer-operated process.** The place where a Claude Agent SDK agent runs. This term marks the SDK's middle position: the loop and tool execution come with the SDK, while operating the process remains the developer's job. It suits someone who has no wish to write those two pieces but still wants to run the agent personally.

**Hosted.** Run by Anthropic on the developer's behalf. The word separates Claude Managed Agents from the Claude Agent SDK. The two paths remove the same writing work, the agent loop and tool execution, and they differ in who operates the result. With the SDK it is the developer, and with Managed Agents it is Anthropic.